**Why a Claude Code setup on Google Cloud may need a day or two of lead time**

Allow for 24-48 hours when preparing Claude Code to run on Google Cloud's Agent Platform, the service formerly called Vertex AI, because approval of a model access request may take that long. Access is something you ask for: pick the Claude models you plan to use, such as Claude Sonnet 4.6, and request them. The place to find them, by searching for "Claude", is the Agent Platform Model Garden at https://console.cloud.google.com/vertex-ai/model-garden.